**When I reveal an MCP tunnel's token through the Admin API, the response has an `id` starting with `ttkn_`. That's just my tunnel's ID again, right?**

It isn't. The tunnel's ID is what you supply as `tunnel_id` in `POST /v1/organizations/tunnels/{tunnel_id}/reveal_token`. The `id` in the returned `BetaOrganizationTunnelToken` object identifies the current token value instead, as in `ttkn_bb97000eaec162831399ca9b6684a4fdf5be49ace5683057b017aab5c87e19e0`.

That identifier is stable while the token stays the same, and it changes when the tunnel's token is rotated. Comparing the `id` from two calls therefore shows whether a rotation occurred between them. The Reveal Tunnel Token endpoint of the Claude Admin API is deprecated, superseded by `/v1/tunnels` on the Claude API, and will be removed after a migration window.